**Q: I heard that chat and cloud recording work fully in the Zoom Video SDK on Linux, even though rendering is more restricted there. Can you confirm?**

A: That agrees with the feature table in the video-sdk/linux skill of the partner-built Zoom plugin for Claude, in anthropics/knowledge-work-plugins. Chat and cloud recording are both marked as having full Linux support. Six other features carry the same rating: session management, raw PCM audio, virtual camera/mic, live streaming, live transcription and the command channel. On the rendering side, the skill notes that Linux has no Canvas API and lists raw YUV420 video as the only rendering option.